**Evaluator output format in the Cookbook's evaluator-optimizer example: JSON? Numeric score?**

It's neither of those. The example in the Claude Cookbook recipe (December 2024), in which one LLM call grades what another generated, asks for two XML tags. The first carries one of three verdicts, and the second explains what needs improvement and why:

```
<evaluation>PASS, NEEDS_IMPROVEMENT, or FAIL</evaluation>
<feedback>
What needs improvement and why.
</feedback>
```

The prompt asks the model to write its evaluation concisely in that format. The recipe's Python code then reads each tag with its `extract_xml` helper, which returns the content of a named tag:

```python
evaluation = extract_xml(response, "evaluation")
feedback = extract_xml(response, "feedback")
```